**Q: My understanding is that in anthropic-sdk-rust two conflicting options should fail outright and not just log a warning. Correct?**

Yes. The CLAUDE.md contributor guide in the anthropic-sdk-rust repository says, "Two options that conflict are an error, not a warning." It attaches one caution: rejecting an option that the SDK used to ignore is a breaking change, so you have to deprecate that option first.

Two nearby rules limit what the library may output. Secrets are kept out of errors, logs and debug output, which applies to the error you write for the conflict. Library code also never prints to stdout.